A tutoring service starts students on a Sonnet model and escalates hard math problems mid-conversation. The developer assumes that any bigger model will pick up the reasoning so far. Under preserved thinking, which decides whether a Claude model can use thinking blocks sent back from earlier turns, even a move to a more capable model can drop it.

Among models with preserved thinking, blocks from Claude Sonnet 5.6 have two readers: Sonnet 5.6 and Claude Opus 5.6. Blocks from Claude Sonnet 5.5 have more: Claude Fable 5.2, Claude Mythos 5.2, Opus 5.6, Claude Opus 5.5, Sonnet 5.6, and Sonnet 5.5. Claude Fable 5.1, Claude Mythos 5.1, and Claude Haiku 5.5 can't read Sonnet 5.5's blocks.

Opus 5.6 is therefore an escalation target that keeps the reasoning from either Sonnet version. Elsewhere, unreadable blocks are dropped for that request without an error.